A hobbyist who catalogs garden plants is writing his first Python script against Claude on Google Cloud's Vertex AI. He has his question ready as a plain string and is unsure how to package it, or how to mark who is speaking.

In the Anthropic Python SDK, the `messages` list passed to `client.messages.create` is made of dictionaries with two keys. The `role` key says who the message comes from and is either `"user"` (text written by a human) or `"assistant"` (text that Claude generated). The `content` key holds the actual text.

```python
message = client.messages.create(
    model="claude-haiku-4-5@20251001",
    max_tokens=1000,
    messages=[
        {
            "role": "user",
            "content": "Which herbs tolerate shade? Answer in one sentence"
        }
    ]
)
```

His question is human-written, so its role is `"user"`. The `client` is an `AnthropicVertex` instance, the SDK's client for Vertex AI.